A procurement form for a city parking office asks one blunt question about the planned permit-entry bot: is Claude's ability to drive desktop software stable on the cloud that the office ends up choosing? The choice hasn't been made yet.

The bot relies on the computer use tool, which gives Claude screenshot, mouse and keyboard control of a desktop. Its status is stable on every platform listed for it:

- Claude API
- Amazon Bedrock
- Amazon Bedrock (bedrock-runtime)
- Claude Platform on AWS
- Claude Models on Google Cloud (Anthropic managed)
- Claude Models on Google Cloud (Google managed)
- Microsoft Foundry

Stable status doesn't settle the tool version. Claude Opus 4.7, Claude Opus 4.6, Claude Sonnet 4.6 and Claude Opus 4.5 support computer use only through `computer_20251124`, which requires a beta header, and Claude Opus 5.5 on the Claude API accepts only `computer_toolset_20260801`.